`/v1/agents`, `/v1/sessions` and `/v1/environments` are the endpoints covered by the data handling terms of Claude Managed Agents (beta). Those terms have two parts. Managed Agents is not eligible for zero data retention (ZDR), with self-hosted Managed Agents under Legacy ZDR as the exception, and it is not eligible for HIPAA.